**We drive Claude Code both by hand and from an Agent SDK program. Can an Interrupt hook tell which of the two stopped a turn?**

Look at `via`, an optional field in the `Interrupt` hook input (Claude Code v2.1.335 or later). Its value is `terminal` if the interrupt originated in the session's own terminal, and `client` if it arrived as a request from an app or service, an Agent SDK program being one example. Since it is optional, handle the case where it is missing.

When you press `Esc` while Claude is responding, the event-specific part of the input is:

```json
{
  "hook_event_name": "Interrupt",
  "source": "user",
  "reason": "stop",
  "via": "terminal"
}
```